**When Google Cloud Storage shows "Not available yet" in the Claude Console**

Seeing **Not available yet** on **Google Cloud Storage**, or finding the **Connect storage** button absent or unavailable, means it's time to contact your Anthropic account team. These signs can appear while you connect a customer-owned bucket for Enterprise Frontier Safeguards (beta). Normally, on Claude Platform, you work in the Anthropic organization whose workspaces will use the bucket, choose **Organization** at the top of the page, click **Connect storage**, and pick **Google Cloud Storage**. All of this starts on the Claude Console's Data retention page, at platform.claude.com/data-controls/retention.